**Is there one place to see what Claude Code has been trying to warn me about?**

*Question:* I think Claude Code flashed something about my login running out, but I missed it. Can I pull those alerts up again?

*Answer:* Type `/notifications` at the start of your message. Claude Code then lists the notifications for the session you are in. An expiring login is one example of what appears there, and an MCP server that needs you to sign in is another.

Two conditions apply. The command needs Claude Code v2.1.348 or later, and it is being rolled out gradually, so even a new enough version may not offer it yet. To find out, type `/` and look for `/notifications` among the commands in the menu.